**Questions and Answers on the month-end-prep Close Packet**

*What is a close packet?*
It is the pair of files described in the Close Packet Format Reference of month-end-prep, a skill in Anthropic's small-business plugin in the GitHub repository anthropics/knowledge-work-plugins. One file is an xlsx workbook, and the other is a PDF summary one page long.

*Why do amounts on the P&L sheet show "USD" or "GBP" and not a symbol?*
The format tells Claude to use the business's ISO currency code and never a bare symbol. Its sample number formats are `"AUD "#,##0.00`, `"GBP "#,##0.00` and `"USD "#,##0.00`. Negative values appear in red. The PDF's key figures likewise use the business's own code, and the `AUD` in the reference's sample layout is only an example.

*What does the PDF contain?*
Below the business name and month, Key Figures lists Revenue, Gross Margin and Net Income. Payroll, with its run count, joins them only when a payroll connector is connected. A plain-English P&L narrative of 150–250 words follows, then counts of items needing attention, missing receipts and open flags. When all is clear, "Books are clean — no open items." replaces the counts. The page ends with "Prepared [Date] · Powered by Claude".

*Are there print requirements?*
Margins must be at least 0.75 in on every side so the page prints cleanly, and the font is a clean sans-serif, Helvetica or equivalent. A logo is not required.

*What does `UNRECONCILED_IN_LEDGER` mean on the workbook's Reconciliation sheet?*
It identifies the bank-feed case, in which a payout is a ledger line not yet matched to a document. The reference describes this as the usual shape in Xero.